After years of relying on fail2ban, a freelance consultant is moving a client to CrowdSec. She asks whether Claude's help would stop once the software is installed, or whether it would extend to upgrades, add-ons and the migration itself.

The CrowdSec skill in the Claude marketplace covers the full operational lifecycle of CrowdSec. Its listing names these areas:

- installation and upgrades
- hub collection management
- bouncer deployment
- WAF/AppSec setup (a WAF is a web application firewall)
- Console enrollment
- LAPI/CAPI connectivity
- fail2ban migration

The listing also names CrowdSec's `cscli` tool among the things the skill handles. Her whole project, from the first install through the move off fail2ban, is therefore within its stated scope. She can begin with the listing's example prompt "Migrate my fail2ban setup to CrowdSec" and raise upgrades or Console enrollment with the same skill later.